# Troubleshooting: An Advisor Thread Looks Unlike Other Threads in Claude Managed Agents

This entry applies to Managed Agents sessions (beta `managed-agents-2026-04-01`, Python SDK) whose `multiagent` roster has an advisor entry, meaning a stronger model that the working model consults during a turn. Each consultation gets a fresh thread.

**Symptom: `thread.agent` is not the agent snapshot you expected.**
This is by design. A platform advisor has no Agent resource behind it, since you declare it in the roster and never create it separately. The thread therefore carries the roster entry itself, `{"type": "advisor", "model": ...}`. Code that handles both kinds of thread should branch before it reads fields from `thread.agent`.

**Symptom: `thread.status` is `terminated`.**
That status is the normal state of a completed consultation, because an advisor thread terminates itself upon delivering its advice. It remains retrievable, with its usage available to read.

**Symptom: you are unsure whether a child thread is an advisor or an ordinary child.**
Test `thread.agent.type == "advisor"`. That check identifies a platform advisor more reliably than looking at the name.

The following function inspects a thread by id and covers all three points:

```python
import anthropic

client = anthropic.Anthropic()
BETAS = ["managed-agents-2026-04-01"]

def describe(thread_id, session):
    thread = client.beta.sessions.threads.retrieve(thread_id, session_id=session.id, betas=BETAS)
    if thread.agent.type != "advisor":
        return f"{thread.id} is an ordinary thread"
    return (
        f"{thread.id} model={thread.agent.model} status={thread.status} "
        f"in={thread.usage.input_tokens} out={thread.usage.output_tokens} "
        f"amount={thread.usage.list_cost.amount}"
    )
```

In the Claude Cookbook advisor notebook of July 23, 2026, the finished consultation thread reported `agent.type=advisor`, `model=claude-opus-5` and `status=terminated`. The `amount` value is in minor units of USD.